Kwame is a backend engineer who has Node.js, Docker and the `ant` CLI installed. He wants to go from an empty folder to a working copy of Anthropic's Eval-Driven Agent Development workshop, which builds an eval for a Claude Managed Agent that generates slide decks, and he wonders why Docker is involved at all.

Setup takes three steps: clone and install, authenticate, and build the render image.

```bash
# 1. Clone and install
git clone <REPO_URL>
cd eval-driven-agent-development
npm install

# 2. Authenticate
export ANTHROPIC_API_KEY=sk-ant-...

# 3. Build the render image
docker build -t cwc-pptx-render .
```

The last command answers his question. The image, tagged `cwc-pptx-render`, puts LibreOffice in a container, and the grader uses that container. Kwame supplies his own key in place of `sk-ant-...`, taken from platform.claude.com/settings/keys, and he runs `docker ps` to confirm that Docker responds without an error.